**Q: We want our integration to create new files in Zoom Docs and also browse what sits beneath an existing file. I figured `docs:write` alone would handle both. Will it?**

Not according to the API lists in the Zoom plugin for Claude (anthropics/knowledge-work-plugins), whose classic OAuth scopes reference comes from Zoom's developer docs. `docs:write` edits a file's basic info and has two associated APIs, Create a new file and Modify metadata of a file. The browsing call, List all children of a file, is listed under `docs:read`, the scope that gets a file's basic info, together with Get metadata of a file. By those lists, creating files maps to `docs:write` and listing a file's children maps to `docs:read`, so your integration touches both scopes.